**I run coaching sessions and I'm new to all this. If we put Zoom into our Android app, what would it use for group work, and how would we know who showed up?**

The partner-built Zoom plugin for Claude covers this case in its Android Meeting SDK skill, under the scenario called "Training/coaching session app". For the session itself, the app uses breakout room flows and in-meeting chat flows. To learn who attended, it tracks lifecycle events, and the same tracking feeds session analytics. The scenario is a high-level outline and does not name the individual events to record. You can find the plugin in the anthropics/knowledge-work-plugins repository on GitHub.